**Q: I've always assumed that any app installed through MDM should have self-updating switched off. Should I do that for Claude Desktop?**

Only if your MDM (mobile device management tool) also manages Claude Desktop versions. The policy key `disableAutoUpdates` is a Boolean that defaults to false, and setting it to true disables automatic updates. It is meant for the case where your MDM handles versions. If you only provision the install once, leave the key unset and the app will update itself afterward.

Team and Enterprise administrators can set the key as a system policy. On the Enterprise plan, owners can also control updates with "Auto-updates" in Organization settings > Capabilities (beta, Claude Desktop 4.29.0 or later), though a matching policy on the computer takes precedence there.